An organization deploying Claude Enterprise may want to know how much of its workforce has been trained, or to connect access and feature rollout milestones to finished training. If it uses a learning management system (LMS), it can do both by turning Claude training into courses whose completion is tracked. This approach, one of four parts of the recommended structured training program, is called LMS Integration.